**I've drafted patents for years and my style differs a lot from my partner's. Won't an AI assistant like Solve Intelligence flatten everything into one house voice?**

Solve Intelligence designed its product around that difference. Angel Wang, its Partnerships Lead, explained the problem: "Two excellent attorneys can look at the same invention and make very different choices about claim scope, drafting style, level of detail, or how aggressively to distinguish the prior art." The company built that judgment into the product through four mechanisms: templates, prompt libraries, project instructions and custom skills. According to Anthropic's case study, Claude follows them at every step, so drafts match each attorney's and firm's style and come back already reading like that attorney's work.